**Q: Ineligible end customer, no EFS, no ZDR. Skip the user profile?**

No. On Claude Platform, a customer who isn't eligible for Enterprise Frontier Safeguards (EFS), or who gets neither EFS nor zero data retention (ZDR) from you, still needs a user profile. Create one if they have none, and leave it unmarked. Their requests carry that profile's ID and go through the workspace without EFS.

Check one setting before sending traffic. If Access Transparency is on for the workspace without EFS, or for your whole organization, Anthropic can refuse these requests because the user profile isn't approved. In that situation, ask your Anthropic account team how to serve these customers before you send anything.